**Q: Claude Fable 5.1 at `low` effort describes developer tools from memory without searching. Can a prompt fix that?**

It can help. Use the system prompt to tell Claude Fable 5.1 that recognizing a name differs from knowing its current state:

```text
When a query centers on a name you do not confidently recognize, or recognize from a fast-moving area like AI models and developer tools where the landscape shifts within months, the name itself is the thing to verify: search before answering, and include the name as the user wrote it in at least one query alongside any reformulations. This holds even when you have some background on it — partial background is exactly what makes an out-of-date answer sound authoritative, so familiarity is not a reason to skip the search.
```

The second sentence covers half-known names, where stale answers sound confident.